A dependency loaded with Claude Code's `--plugin-dir` flag is exempt from version constraints, the semantic-version ranges such as `~2.1.0` that a plugin declares for the plugins it relies on. Because nothing is checked, the local copy's `plugin.json` can leave out `version`. Dependency entries that name a marketplace match the local copy too, provided you run Claude Code v2.1.242 or later.

```bash
claude --plugin-dir ./my-dependency --plugin-dir ./my-plugin
```